**Reusing SSO sessions and keeping control of audit logs**

Signing in with the SSO and browser sessions that users already have, without managing tokens, is one reason to run an MCP server locally for Claude Desktop. Wanting full control over authentication, authorization, and audit logs is another, and so is a need for admin controls at the organization level, including custom uploads and allowlists. All three point to an MCP Bundle (MCPB). OAuth flows with server-side token management point to a remote connector instead.